**The Claude Fable family on `bedrock-runtime`**

Claude Fable has three versions in Anthropic's model list for Amazon Bedrock, each with its own base ID and inference profile prefixes:

- Claude Fable 5.2: `anthropic.claude-fable-5-2`, with `global`, `us` or `eu`
- Claude Fable 5.1: `anthropic.claude-fable-5-1`, with `global` or `us`
- Claude Fable 5: `anthropic.claude-fable-5`, with `global` or `us`

None of the three is listed with `jp` or `au`. The prefix determines where AWS routes a request, and AWS's Anthropic model cards can differ since AWS adds prefixes over time.